A newsroom fact-checking agent builds its list of beta headers per request, looking only at what the newest message adds. Partway through a story it brings in an Anthropic-defined server tool that needs a beta header of its own, and the next request omits that header.

The header logic has to remember the whole conversation. The Messages API beta `inline-tools-2026-09-15` lets a `tool_addition` block in a `role: "system"` message define a tool by value, but dated tool types retain their own beta headers. If the server tool requires one, it must accompany every later request in that conversation. In the Python SDK, with a model like `claude-opus-5-6`, keep the tool's header in the `betas` list of `client.beta.messages.create` next to `inline-tools-2026-09-15`. The inline header is accepted on the Claude API, Claude Platform on AWS, Claude Models on Google Cloud (Anthropic managed) and Microsoft Foundry.